Priya runs engineering at a logistics firm, and her developers already write small apps with Claude. She wants to know where those apps could be hosted and whether any hosting option is offered alongside Anthropic's own products. Browsing the Claude Marketplace, she finds Netlify Enterprise, filed under the category "Deployment platform" and labeled "Powered by Claude". The listing calls Netlify a unified, secure platform to build and deploy apps. Its opening line states the intended split: "Build your apps with Claude, bring them to life on Netlify." For Priya, that describes two steps with two tools. Her team would build the apps with Claude, and Netlify would be the platform where the finished apps are deployed.